**Keeping shell settings out of your server's model calls**

A self-hosted Claude Managed Agents server on Docker Compose can end up making model calls with a base URL, API key, or auth token from your shell, because Compose forwards those values. Clear them before running Compose:

```bash
unset ANTHROPIC_BASE_URL ANTHROPIC_API_KEY ANTHROPIC_AUTH_TOKEN
```

A stack with extra Compose files needs all of its files named, counting `docker-compose.yml` and `docker-compose.override.yml` if present. They go in `COMPOSE_FILE`, as in `export COMPOSE_FILE=docker-compose.yml:docker-compose.egress.yml`. A stack with its own project name needs that name exported as `COMPOSE_PROJECT_NAME`.